A developer maintains a bot that sorts incoming bug reports for a mobile game studio. Caching is already on, yet every request still carries full-size screenshots and a long catalog of tool definitions that the bot seldom touches.

On Claude Platform, the next step is input trimming: resize images before sending them, and mark seldom-needed tool definitions `defer_loading` behind tool search so that they are not all loaded up front. Anthropic measured this pair on top of prompt caching with Claude Sonnet 5 on August 19, 2026, using three runs per setting and default thinking. Its 20-issue triage job fell from $0.57 USD to $0.42 USD a run, a 26% cut. A long variant of the job fell from $1.38 USD to $1.09 USD, or 21%. The studio's bot can keep caching on and add both trims.